Granting verification access is the middle step in linking a cloud account to an Anthropic organization. Before it, you identify the AWS account, Google Cloud project, or Azure subscription, and after it, you verify. The grant gives Anthropic read access, which differs by cloud, and you can remove that access later. Unlinking is another matter, because only Anthropic can unlink an account or move it to another organization. The process ends with an account that shows as Linked in the Verification Portal.